**`mcp_toolset` and `mcp_servers` must match**

An `mcp_toolset` entry in the `tools` array refers to a Model Context Protocol (MCP) server declared in `mcp_servers`, and Claude Managed Agents (beta) enforces the link in both directions. Every declared server must be referenced by an `mcp_toolset`, and every `mcp_toolset` must reference a declared server. The API rejects a definition that breaks either rule. This fragment of an agent definition is a valid pairing:

```json
{
  "mcp_servers": [
    { "type": "url", "name": "github", "url": "https://api.githubcopilot.com/mcp/" }
  ],
  "tools": [
    { "type": "mcp_toolset", "mcp_server_name": "github" }
  ]
}
```